Four setups exist for sending model calls from self-hosted Claude Managed Agents through a gateway that you run, and the gateway's accepted requests select among them. InvokeModel requests in Amazon Bedrock's style need the `gateway` provider with `bedrock-invoke`. Requests in the `rawPredict` style of Claude Models on Google Cloud (Google managed) need it with `vertex-raw-predict`. Claude API requests go either through the default `anthropic` provider and `ANTHROPIC_BASE_URL`, or through the `gateway` provider with `anthropic-messages`. The provider is named in `inference.provider`, and the format in `inference.gateway.format`.